Can a model act as its own advisor? For Claude Sonnet 5.6 the answer is yes: it is a supported advisor for its own requests. That matters during migration, because Claude Sonnet 5.6 answers with a 400 error when Claude Sonnet 5.5 fills the advisor role, and affected code must change to a supported model. This narrower set of advisors is a breaking change in the advisor tool, a beta feature of the Claude API.